**Q: I can edit our Claude Tag instructions fine, and I see a list of connections on the same page, but I can't add one. Bug?**

That is how the permissions work. The Claude Tag channel settings page, opened with the Configure link under any Claude reply, lists the channel's connections, but only admins and channel managers can add them. Editing rights for the instructions are broader: by default, any channel participant who is a member of your Claude organization can change those and the Respond automatically setting. Being able to edit instructions therefore doesn't mean you can add a connection. When something you need is locked, ask whoever manages Claude Tag for your channel.